**What's the equivalent of `.stream()` in the other Anthropic SDKs?**

*I know `client.messages.stream()` from Python. Now I'm porting to Go and helping teammates on Java and C#, and I can't find a method by that name.*

The name changes by language. `.stream()` is the general name of the Anthropic SDK call that streams a Claude Messages API response, and these SDKs use a different one:

| SDK | Streaming call |
|---|---|
| Java | `.createStreaming()` |
| C# | `.CreateStreaming()` |
| Go | `.NewStreaming()` |
| PHP | `->createStream()` |
| Rust | `.create_stream()` |

For your Go port, that means `.NewStreaming()`. Whatever the spelling, the call does the same job: it keeps the HTTP connection alive with server-sent events while the response is generated.